A computational biologist runs the same sequence of analysis steps with Claude each week, typing one instruction, waiting, then typing the next. When she leaves for a seminar, the work stops. AI Fluency for Scientists, a Claude Academy course in beta, names the cause: in a chat the user directs every step, so the AI saves time only while the user is there. The course's section Learn to work agentically teaches the alternative, which is handing over a whole workflow and knowing whether the result can be trusted. By the end of that section she will have a tested skill that does part of her work the way she would do it, and an agent that reports on her field every week.